**Q: The Claude Compliance API has "local" and "remote" session paths. What's the difference, and do they need separate credentials?**

The split is by where the session lives. Both launched in beta for Claude Enterprise organizations:

| Path prefix | Added | Covered at launch |
|---|---|---|
| `/v1/compliance/apps/sessions/remote` | August 3, 2026 | Cowork sessions started on claude.ai web or mobile |
| `/v1/compliance/apps/sessions/local` | August 11, 2026 | Cowork and Claude Code sessions running on users' machines |

One credential serves both: your existing Compliance Access Key with the `read:compliance_user_data` scope. The beta label didn't last long for these products, as the session endpoints left beta for Cowork and Claude Code sessions on August 26, 2026.